**If we pick Purview labels in Claude Enterprise, is it guaranteed that Claude never reads labeled Microsoft 365 documents?**

No, it is not a guarantee: Anthropic describes the behavior as best-effort. In a public beta rolling out on Claude Enterprise plans, your organization can pick Microsoft Purview sensitivity labels. Claude then won't read the content of Microsoft 365 files and email that carry those chosen labels, on a best-effort basis. The feature covers both files and email, and it applies to the labels that your organization selects. As a public beta still rolling out, it may not have reached every Enterprise organization yet.